**How to Get Started on an Unfamiliar Codebase with Claude Code**

Anthropic's article on the benefits of agentic coding claims that onboarding falls from weeks to one or two days when developers work with agents, AI systems such as Claude Code that execute development tasks autonomously. Augment Code's Chief Scientist, Guy Gur-Ari, made a related observation: "Tasks that would take weeks for a developer to learn can now be completed in a day or two." The steps below draw on Anthropic's description.

1. **Ask the agent first.** Have it explain the system architecture, trace how a feature is implemented or clarify a design pattern. Senior team members are not interrupted, and Anthropic says the bottleneck of a few senior engineers understanding critical systems disappears.

2. **Hand over a bug.** For a production issue, Anthropic says a system like Claude Code analyzes the error report, searches log files, follows the issue across services and finds the root cause. It writes a fix that doesn't break dependent systems, adds tests for the edge case and prepares a documented pull request. A wrong first hypothesis leads it to alternative explanations rather than a halt.

3. **Attempt a multi-file change.** Anthropic says Claude Code reads the project structure, understands build configurations and recognizes framework conventions. In a data model refactor touching dozens of components, it is said to update references, align type definitions and make database migrations handle edge cases.

4. **Stay in the reviewer's seat.** Anthropic says complex refactoring, performance optimization and security audits, which typically need senior expertise, can go to agents while you review and guide the approach.